**What does the `modernize-review` command in the code-modernization plugin do?**

It has a person confirm or correct business rules that depend on judgement. The command belongs to the code-modernization plugin for Claude Code, published in the GitHub repository anthropics/claude-plugins-official. It reads the rules in `analysis/$system/BUSINESS_RULES.md`, where `$system` is the name of the system being modernized, asks someone to decide them, and records each answer so that the plan and the build honor it. Its arguments are:

```
<system> [flagged|p0|all]
```

The first argument names the system. The optional second argument is the scope, which sets how many of the rules come up for review.